An organization comparing the two tiers above Defense Access for a constrained product in the Cyber Verification Program will find only one summarized item that changes between them. At Red Team Access the formal review concerns productizing with Red Team Access capability, while at Specialized Access it concerns productizing with Specialized Access capability. Data separation, vulnerability management, misuse monitoring, the fallback, the pen test and the threat model appear for both. This comparison reflects the access tier summary of the Anthropic Cyber Defender Program Requirements, version 1.0, effective November 16, 2026; Anthropic's added written requirements can still vary by product.